**How to Pick Zoom Calendar Scopes for Calendars, Calendar Lists and ACL Rules**

The Zoom plugin for Claude, kept at `partner-built/zoom-plugin` in Anthropic's knowledge-work-plugins repository, includes `skills/oauth/references/granular-scopes.md`. That file, drawn from developers.zoom.us/docs/integrations/oauth-scopes-granular/, maps each Zoom API endpoint to its granular OAuth scopes, meaning per-endpoint permission strings. For these three Zoom Calendar groups, start by identifying what the app touches.

**Step 1: Check whether it works on a calendar itself.** Getting the specified calendar uses `calendar:read:calendar`, creating a new secondary calendar uses `calendar:write:calendar`, updating one uses `calendar:update:calendar`, and deleting a calendar owned by a user uses `calendar:delete:calendar`. Each has an `:admin` variant.

**Step 2: Check whether it works on ACL (access control list) rules.** Create a rule with `calendar:write:acl`, read one with `calendar:read:acl`, update one with `calendar:update:acl`, and delete one with `calendar:delete:acl`. Listing the rules of a specified calendar uses `calendar:read:list_acl`. These five also come in `:admin` form.

**Step 3: Check whether it works on the user's own calendarList.** Inserting an existing calendar into the list uses `calendar:write:calendar_list`, removing it uses `calendar:delete:calendar_list`, updating an entry uses `calendar:update:calendar_list`, and fetching one uses `calendar:read:calendar_list`. Listing the calendars uses the plural `calendar:read:list_calendar_lists`.

**Step 4: Settle the suffix.** For steps 1 and 2, choose the plain scope or its `:admin` form. For step 3, the reference shows only the plain scope, with neither `:admin` nor `:master`.